The booking assistant for a hair salon can word a confirmation nicely, yet the calendar never changes and no email goes out. The developer has connected Claude to a chat window and to nothing else.

Sending an email, writing a file and updating a record are actions with side effects. Claude can describe such actions, but only a tool can perform them, so this feature requires tool use in the Claude API.

The developer writes a schema for each action, for example one to move an appointment and one to send a confirmation, and includes them in the request's `tools` array. When Claude calls one, the response has `stop_reason: "tool_use"` and a `tool_use` block holding the tool name and JSON arguments. The salon's code makes the change and reports the outcome in a `tool_result` block.